**We finished setting up ai-governance-legal months ago. If a colleague runs the cold-start interview again, will it silently wipe our profile? And how would we start over on purpose?**

It shouldn't wipe anything silently. The cold-start-interview skill in Anthropic's claude-for-legal repository treats a populated practice profile as already configured, and without the `--redo` flag it does not overwrite the file unless you confirm. To start over deliberately, pass `--redo`:

```
/ai-governance-legal:cold-start-interview --redo
```

That flag re-runs the full interview and overwrites the profile at `~/.claude/plugins/config/claude-for-legal/ai-governance-legal/CLAUDE.md`.